# The Privacy Currency Watch in the Privacy Counsel Plugin

Anthropic's claude-for-legal repository on GitHub includes privacy-legal, also called the Privacy Counsel Plugin, which supports in-house privacy counsel. One of its reference files, `references/currency-watch.md`, is titled Privacy Currency Watch. It collects the areas of privacy law most likely to have moved since model training, so that an effective date, threshold or obligation is verified before anyone relies on it. The file's last-verified date is 2026-05-10.

That date controls how far the file can be trusted. Once it is more than 90 days old, the file counts as stale, and every entry has to be verified before use. The file gives its reason in one sentence: "A stale watch list is worse than no watch list — it looks current while being wrong." Anyone who updates an entry is also expected to change the last-verified date at the top.

Two instructions apply to the plugin's skills. The first concerns reading the file. A skill checks the last-verified date before anything else, and if the file is stale it says:

> "The currency watch was last verified [date] — [N] months ago. I'm using it as a checklist of areas to search, not as a source of current status."

The second concerns citing law. When a skill cites a privacy rule, effective date or threshold, it should add this note:

> "Privacy law is moving — this may have changed since my training. Verify at [source]. See `references/currency-watch.md`."

The first statement depends on the age of the file, while the second accompanies any such citation.